**To be future-proof, I planned to allow every signing algorithm that Anthropic's discovery document lists. Good idea for ID tokens?**

No, pin exactly one. The ID token from Sign in with Claude (a Beta Service) is a JSON Web Token: a set of claims about your user, signed by Anthropic. Your JWT library needs two inputs to verify that signature. The first is the keys, which are Anthropic's public keys at the `jwks_uri` given in the discovery document. The second is the algorithm, and you should permit only the one that your app uses, whatever else the document lists. That is ES256, unless you switched your app to RS256. After the signature passes, you still have to check `iss`, `aud`, `exp` and `nonce` before trusting the claims.